**We're moving to Claude Platform on AWS. Can I recreate our per-workspace caps there?** *Today each team's workspace has its own rate limit and spend limit.*

Only partly. On the Claude API, an organization can give each workspace spend and rate limits to guard its workspaces against overuse. Claude Platform on AWS doesn't offer per-workspace rate limit configuration, so that part of your setup has no equivalent there.

Spend limits have a narrower exception: they aren't available for the default workspace on Claude Platform on AWS. The same default-workspace exception applies on Claude Models on Google Cloud (Anthropic managed).

Wherever you do set workspace limits, remember that they can't raise the organization's own limits. They only restrict a workspace within what the organization already has.